If Claude Code refuses `claude --bg --permission-mode bypassPermissions`, one known cause is that you have never accepted the warning about running without permission checks. The remedy is to open an interactive session with `bypassPermissions` enabled and accept the dialog there. Background sessions go by a recorded acceptance, and the places where that record counts for them are user settings and managed settings.